An organization that opted in during the beta does not lose its setting now that Claude Data's dashboard-sharing feature is generally available; the feature remains on for it. For Enterprise plans in general, though, the default is still off. The feature in question shows colleagues a shared dashboard's results through the connections of whoever shared it, and Anthropic's Claude changelog names it live sharing.